After Tomasz added one new check before tool calls, every hook in his team's Claude Code settings file vanished from `/hooks`, including ones that had worked for months. His new entry under `PreToolUse` listed tool names as a JSON array: `"matcher": ["Edit", "Write"]`.

A hook's `matcher`, the field that says which tools it applies to, has to be a single string. An entry with an array doesn't show up in `/hooks`. Claude Code reports it as an invalid setting when an interactive session starts, and `claude doctor`, run from the terminal, reports it too.

The damage spread because of the event involved. When the array sits under `PreToolUse`, `PermissionRequest`, or `PreSkillShellCommand`, the rest of that file's hooks fail to load as well. Tomasz rewrites the line as one string:

```json
"matcher": "Edit|Write"
```